**Q: Am I right that Anthropic's clinical-trial-protocol skill lets the draft say outright that participants might not benefit?**

Yes. The skill, part of the anthropics/healthcare repository, tells Claude to be realistic about immediate potential benefits and allows the statement "No guarantee of benefit; participants may receive placebo".

Immediate benefits that the protocol can describe are symptom improvement (specifying the symptoms, magnitude and timeframe), disease control or regression, access to a novel intervention, and close monitoring by the study team, including regular assessments and access to study-related care. Long-range potential benefits are listed separately: a durable response or long-term disease control, improved quality of life, reduced need for other treatments, and a contribution to generalizable knowledge for future patients.